**Q: Our codebase mixes several languages. I assume the claude-code-security-review GitHub Action only handles a few popular ones, like most scanners I've used?**

No. Its README lists "Language Agnostic" as a feature and says the action works with any programming language. Five other features appear alongside it. The analysis is AI-powered, using Claude's reasoning (the default model is Opus 5.6) to detect vulnerabilities. Scanning is diff-aware, meaning that for pull requests only the changed files are analyzed. Security findings are posted automatically as PR comments. Contextual understanding takes the review beyond pattern matching to the semantics of the code. Finally, false positive filtering reduces noise so that attention goes to real vulnerabilities.